Choosing a model for an agent that must reach an MCP server under its own identity? In Claude Managed Agents, the Haiku options are `claude-haiku-4-5-20251001` and `claude-haiku-5-5`. Sonnet offers `claude-sonnet-4-6`, `claude-sonnet-5`, `claude-sonnet-5-5` and `claude-sonnet-5-6`. Opus covers `claude-opus-4-5-20251101`, `claude-opus-4-6`, `claude-opus-4-7`, `claude-opus-4-8`, `claude-opus-5`, `claude-opus-5-5` and `claude-opus-5-6`. Mythos has `claude-mythos-preview`, `claude-mythos-5`, `claude-mythos-5-1` and `claude-mythos-5-2`, and Fable has `claude-fable-5`, `claude-fable-5-1` and `claude-fable-5-2`. All of them are supported for workload authorization grants, a by-request beta on the Claude API.